Four platforms let you list, interrupt, and archive the per-agent threads of a multiagent session: the Claude API, Claude Platform on AWS, Amazon Bedrock, and Claude Models on Google Cloud (Anthropic managed). Availability is beta on each one. These per-agent threads are called session threads, they belong to Claude Managed Agents, and the beta header that identifies the feature is `managed-agents-2026-04-01`.